# Decision Guide: Where Does This Claude Enterprise Change Get Made?

Requests reach a Claude Enterprise admin in many forms, and each one belongs to a particular place. Three places cover the administration: Organization settings, the identity provider (IdP, the company system that defines groups and their members), and Claude Console. Claude Code's managed settings are a fourth place, owned by the platform lead.

| Request | Where it goes |
|---|---|
| Change what a group is allowed to do | Organization settings |
| Adjust connectors | Organization settings |
| Work on governance, spend, or visibility | Organization settings |
| Change who is in a synced group | Identity provider |
| Manage API keys or developer access | Claude Console |
| Change Claude Code's managed settings | Platform lead |

**Is it about permissions or policy for members?** Start in Organization settings. Most controls live there, including groups and roles, connectors, governance, spend, and visibility.

**Is it about membership?** If your groups sync, make the change in the IdP.

**Is it about the API?** Go to Claude Console. It is run as a separate organization and has an admin model of its own. Organization settings and the identity provider don't govern API access, so a developer's request for an API key is handled in Console.

**Is it about Claude Code's managed settings?** Pass it to the platform lead.

One request can span places. Suppose a new engineer needs to join a synced Engineering group and also needs API access. The first part is done in the IdP, and the second part is done in Claude Console.